Geologists load field reports into a survey analysis chat on Claude Fable 5.1 until it holds about 100,000 tokens. Now and then the app must add a rule or dial the reasoning down, and the developer wants the price of each way of doing it.

Anthropic's October 2026 prompt caching test on the Messages API priced the prompt side of one request on a cached 101,000-token conversation (5-minute cache, list prices). For Claude Fable 5.1:

| Change | Cost |
| --- | --- |
| System prompt edit | $1.26 |
| Mid-conversation system message | $0.026 |
| Top-level effort change | $1.02 |
| Per-message effort change | $0.025 |

The cheap options read the cached history, so a new rule should go in a system message and effort should change per message. A system prompt edit can also get a 400 error on the Claude API when an earlier thinking block is sent back.